**How to keep an audit record for Claude Models on Google Cloud (Anthropic managed)**

API activity for Claude Models on Google Cloud (Anthropic managed) is recorded by Cloud Audit Logs, Google Cloud's audit logging, in your project. The default settings leave most routes unrecorded, so a fuller record takes some configuration.

1. **Know where the entries appear.** They are listed under the `claude.googleapis.com` service, which serves the API. Only requests that pass through that service are covered.

2. **Learn the two log types.** Every API route belongs to one of them. Data Access logs cover most routes, including messages, batches, files, skills, models, and Claude Managed Agents resources such as credential vaults, and they are off by default. Admin Activity logs are always on. They cover the encryption key routes and some other organization-level routes.

3. **Turn on Data Access logs.** In the project's audit log settings, enable them for `claude.googleapis.com`. Select every Data Access log type, since different routes write to different ones and a partial selection leaves some routes out.

4. **Cover the Claude Console separately.** The Admin Activity logs show when someone opens the Claude Console, but Cloud Audit Logs can miss what that person does afterward. For a record of changes made in the Claude Console, turn on the Compliance API and read its Activity Feed.

Separately from the audit logs, each successful response from the offering carries the `request-id` header.